Handed the task of checking throughput caps for the "marketing" workspace, a new hire at a greeting-card generator knows its name but not the identifier the request needs. Claude Platform's Rate Limits API addresses a workspace by ID in `/v1/organizations/workspaces/{workspace_id}/rate_limits`, with values like `wrkspc_01JwQvzr7rXLA5AGx3HKfFUJ`.

IDs come from two places. For a one-time check, the Workspaces page in the Claude Console (`platform.claude.com/settings/workspaces`) shows them. For automation, the List Workspaces endpoint returns them, with one catch: it includes the default workspace only when `include_default=true` is passed, so an inventory built without that parameter omits it. With the ID in hand and an Admin API key in `ANTHROPIC_API_KEY`, the Python call is:

```python
import anthropic

client = anthropic.Anthropic()

rate_limits = client.organization.workspaces.rate_limits.list(
    "wrkspc_01JwQvzr7rXLA5AGx3HKfFUJ"
)
```